An application whose Claude API requests now come back as errors may still be pointing at a retired model. On June 15, 2026, Anthropic announced that every request to two particular models would return an error, and that any application still calling them had to switch to another model ID. The two models covered by that retirement were Claude Sonnet 4 and Claude Opus 4.